**Can I leave Claude batch output on Anthropic's side and pull it whenever I need it, say at the end of each quarter?**

A quarterly pull would be too late for most of it. Results from the Message Batches API can be downloaded for 29 days, and the clock starts when the batch is created, not when it finishes or when you first look at it. Once those 29 days have passed, the Message Batch itself remains viewable, but its results are no longer available for download. Treat the batch as temporary storage: after processing ends, retrieve the results and save them in your own system within the 29-day window.